**Offering users a menu of Claude skills**

An application that lets users choose a skill before generating a document needs to know which ones exist. The Claude API can report the available Agent Skills (the instruction-and-file packages that a Messages API request selects through `container`), so the menu doesn't have to be guessed. No beta header accompanies the request, which is:

```
GET /v1/skills
```